An overnight script that sizes thousands of stored prompts can run beside production Claude traffic without shrinking the rate limit that the production messages rely on. The protection works in both directions, since heavy message creation also leaves the script's allowance intact. The script still has a ceiling of its own, set in requests per minute by the usage tier. This separation exists because the token counting endpoint (`messages/count_tokens`) and message creation have independent rate limits on the Claude API.